**Q: My manager wants a finished report. If I tell root-cause-capa in Claude for Manufacturing to "fill it in completely," I get all eight sections of the 8D filled, yes?**

No, six are populated. As long as the 8D (the report with sections D1 to D8) is not blocked by a nonconformance report that is unapproved or cites no requirement, the skill produces it, even with thin evidence, an unresolved tie or that exact request. D1 to D5 and D7 are populated from the evidence, and D4 keeps its ranking of causes and its uncertainty. D6 and D8 stay as empty structured placeholders, because they need a real-world outcome and a human signature. The skill calls a pre-filled D6 "a false record of verification."